Reusing exports, prioritizing on the basis of EPSS, and tracking vulnerabilities across clouds are three capabilities claimed together for one plugin in the Claude marketplace. The listing's own wording is "Supports export reuse, EPSS-based prioritization, and cross-cloud vulnerability tracking." That claim belongs to the listing for Rapid7 Bulk Export, the plugin that works with Rapid7 InsightVM vulnerability data through SQL queries.